**Q: The bracketed flags and tags in my corporate-legal outputs feel like clutter. What happens if I ask the customize command to take them out?**

Expect an explanation of the trade-off first. The `/corporate-legal:customize` skill in Anthropic's anthropics/claude-for-legal repository treats three kinds of markers as guardrails that it calls "load-bearing":

- the `[review]` flag
- source attribution tags on retrieved documents
- `[verify]` tags on cited authorities

Under a rule titled "Flag guardrail degradation", the skill tells Claude to explain the trade-off before removing any of them. The corporate-legal plugin's README describes every output as a draft for attorney review and says citations are tagged so that you know which came from a research tool and which need checking.